# Administrator Q&A: when MCP skills stay off in Claude Code

MCP skills are skills that Claude Code loads from MCP servers. Whether they load depends on how members sign in and connect.

**Our Team or Enterprise members use `/login`. How do we hold skills off through the January 21, 2027 default change?**
Two changes are needed before that date. For claude.ai connectors, an Owner picks **Keep disabled** for **Skills over MCP** under **Organization settings > Connectors**. For other servers, plugin servers included, `disableDirectMcpSkills` goes to `true` in a managed settings source already in use.

**Our Owner can't find a Keep disabled button. Is that a problem?**
No. Without that button, connector skills don't change on January 21.

**Can connector skills come on later by accident?**
They can. If you enable **Plugins and skills** after January 21, **Skills over MCP** may be enabled along with it, so verify afterward that it's off.

**Some developers work through a cloud provider. Which providers support MCP skills?**
Microsoft Foundry, Amazon Bedrock, Claude Platform on AWS, Google Cloud's Agent Platform, and Claude Models on Google Cloud (Anthropic managed). Skills there are off until an administrator turns them on. Developers also need Claude Code v2.1.347 or later, a supported session type, and a Fable model, or Claude Opus 4.8, Sonnet 5, Haiku 5.5, or later.

**We enabled skills for Amazon Bedrock, yet nothing loads. Why?**
Check the endpoint. Skills remain off if `ANTHROPIC_BEDROCK_BASE_URL` or a similar variable points at a proxy or LLM gateway, or if Claude Code connects through a Claude apps gateway. Connect Claude Code to the cloud provider's endpoint.